Orders at a custom print shop are created by a function that expects an exact set of fields: product, quantity and finish. Claude calls this function from a chat with the customer. The Java developer worries about arguments that don't match the expected shape and has begun writing code to patch them up.

Claude's tool use feature, in which the model outputs instructions and parameters for calling a developer's function, supports a "strict" mode aimed at this concern. In tool use, each tool is described by a JSON schema, a definition of the parameters that the tool takes. Strict mode makes the JSON output from the model follow the JSON schema that the developer provides in the input parameters.

For the print shop, the schema for the order function defines product, quantity and finish, and strict mode makes the model's JSON conform to that definition.